**Beginner here. Most of my prompts to Claude Opus 5.5 are easy. How do I make it reason less so I pay less?**

Lower the effort parameter. Adaptive thinking is always on for Claude Opus 5.5, and for Claude Sonnet 5.6 too, so effort is your main control over how much these models reason and what a request costs. Both default to `medium`. Here is a Messages API call one step lower, in Python:

```python
client = anthropic.Anthropic()

response = client.messages.create(
    model="claude-opus-5-5",
    max_tokens=4096,
    messages=[{"role": "user", "content": "Suggest three titles for a post about home composting"}],
    output_config={"effort": "low"},
)
```

Compare a few levels on your own prompts. Avoid `thinking: {"type": "disabled"}`, which returns a 400 error on both models at every effort level.